**`Notes.md` and `notes.md` in the same plugin**

*They coexist happily on my Linux box. Any problem uploading both? Other path gotchas welcome.*

Rename one. The Claude Enterprise Plugins API refuses two paths that differ only in letter case, Unicode normalization, or trailing dots and spaces.

The remaining path rules:

* Paths are relative and contain no `..`.
* The allowed characters are letters, digits, spaces, and `_ . - / ( ) ,`.
* A path is at most 472 characters, and a file name at most 255.
* A path is at most 12 levels deep, and the file name counts as one level.

If your archive wraps everything in a top-level folder, that folder counts toward both the 472 characters and the 12 levels.